**We've had computer use agents in production for a while. How does that tool migrate to Claude Opus 5.6?**

Computer use moves to the toolset, and your starting model decides the step. If your agents run on Claude Opus 5, 4.8, 4.7, 4.6, 4.5, or 4.1, or on Claude Sonnet 5, move computer use to the toolset and update your agent loop as part of the same change.

For agents on Claude Opus 5.5 or Claude Sonnet 5.5, the step is narrower and concerns Amazon Bedrock. There, replace the `computer_20251124` tool with the toolset when you switch to Claude Opus 5.6.